Three weeks into a job as office coordinator at an engineering firm, Helen needs to order desk equipment. She doesn't know what is available to buy, which department and accounting code apply, or who will see her request after she submits it.

The Zip plugin for Claude helps with each part, working through her own account and permissions in the Zip procurement platform. It can search the catalog, which addresses what she can order. It can browse departments, locations, GL (general ledger) accounts, categories and other company settings. For the routing question, it can inspect workflow configurations and intake forms to see how requests are routed. Helen might first ask Claude to search the catalog for standing desks, then ask which GL accounts exist, and finally ask what the workflow configuration shows about routing.